Using `tools` in a Claude API request has a side effect on cost: the API automatically includes a special system prompt for the model. That prompt is what enables tool use, the ability of Claude to call functions. The developer does not write it, yet its tokens are added to the normal input and output tokens when the total cost of the request is calculated. Its size depends on the model. With `tool_choice` set to `auto` or `none` and at least one tool provided, Claude Haiku 4.5 adds 496 tokens and Claude Opus 5.6 adds 285.